One substantive thread or conversation each month is enough activity for a problem-focused discussion group in the Model Context Protocol (MCP) community. A live meeting also counts, provided that 3 or more unaffiliated individuals attend, and a group may do both. These are the expectations that SEP-1302, created 2025-08-05 and now a Final historical record, set for MCP Interest Groups (IGs).